**Timeline: Agent Skills from launch to a possible future**

**October 2025: launch.** Anthropic launches Agent Skills.

**October 2025 to March 2026: what Anthropic observed.** By Anthropic's account, most skill authors turned out to be subject matter experts, not engineers. They knew their workflows but had no tools to answer three questions: does the skill still work with a new model, does it trigger when it should, and did an edit actually improve it?

**March 3, 2026: the response.** Anthropic released skill-creator enhancements intended to give authors some of software development's rigor (testing, benchmarking, iterative improvement) with no code required. It reported two results from its own skills:

- The PDF skill had struggled with non-fillable forms, where Claude had to put text at exact coordinates without defined fields as a guide. Evals, which are tests that Claude does what is expected for a prompt, isolated the failure. The shipped fix anchors positioning to extracted text coordinates.
- Skill-creator's description tuning, run across Anthropic's document-creation skills, improved triggering on 5 out of 6 public skills.

**The state of skills at that date.** Anthropic described a SKILL.md file as essentially an implementation plan, with detailed instructions that tell Claude how to do something.

**A possible future.** Anthropic suggested that better models may blur the line between "skill" and "specification." A natural-language description of what a skill should do may come to be enough, with the model figuring out the rest. Evals already describe the "what," so Anthropic presented the eval framework as a step toward that point and said the description may eventually be the skill itself.